**Q: How does the commercial-legal vendor review work out whether we're the buyer or the seller? Some of our deals are messy.**

The vendor-agreement-review skill in anthropics/claude-for-legal tells Claude to settle that before applying any playbook, by looking at the counterparty. A vendor or supplier providing goods or services puts your company on the purchasing side. A customer buying your product or service puts it on the sales side. The skill expects this to be obvious most of the time. For less clear deals, such as a reseller agreement, a partnership or a revenue share, Claude is to ask: "Which side is [company] on for this agreement — vendor or customer?"